Guesswork has been the method so far for a developer deploying a warehouse label-checking service. He lets the service sign in to the Claude API with tokens from the company's SPIRE deployment, copies variable names out of a colleague's shell history, and cannot tell why some attempts are refused.

He is configuring Workload Identity Federation (WIF), and the WIF reference specifies what he lacks: environment variables, profile configuration, validation rules and errors.

Variables used with SPIFFE include `ANTHROPIC_FEDERATION_RULE_ID`, `ANTHROPIC_ORGANIZATION_ID`, `ANTHROPIC_SERVICE_ACCOUNT_ID` and `ANTHROPIC_WORKSPACE_ID`, plus `ANTHROPIC_IDENTITY_TOKEN_FILE` for a token written to a file. As for validation, Anthropic requires the `iss` and `iat` claims, which the spec for JWT-SVIDs (SPIFFE's signed JWTs) does not mandate.

A failed exchange can return an opaque `401` `authentication_error` with the message `Authentication failed`. The authentication history page in the Claude Console shows the deny reason.